**`processing_status` as the loop condition for a Claude batch**

`processing_status` is the field on a Message Batch that Anthropic Rust SDK code compares with `MessageBatchProcessingStatus::Ended`. As long as the two differ, the batch submitted to Claude's Message Batches API has not ended. The code then sleeps, for example for 60 seconds, and replaces `batch` with the value that `retrieve` returns.

```rust
while batch.processing_status != MessageBatchProcessingStatus::Ended {
    tokio::time::sleep(std::time::Duration::from_secs(60)).await;
    batch = batches.retrieve(&batch.id).await?;
}
```